**Which credential do I need for Anthropic's Usage and Cost Analytics API? A colleague says it's always an `sk-ant-admin` key.**

Your colleague is describing one case. The beta endpoints `/v1/organizations/analytics/usage` and `/v1/organizations/analytics/cost` serve two kinds of organization, and the credential depends on which you have.

A Claude Console organization can use an Admin API key (the `sk-ant-admin...` kind) or an OAuth token with `org:admin`. The default SDK client and the `ant` CLI read the key from `ANTHROPIC_API_KEY` and the token from `ANTHROPIC_AUTH_TOKEN`.

A Claude Enterprise organization, the claude.ai kind, uses a key with the `read:analytics` scope. In those organizations, scoped keys are created by the primary owner in claude.ai.